**Q: Define "first visible output" for a Claude API response. Does displayed thinking count?**

First visible output is either the first text or the start of a tool call, whichever usable output the response begins with. Displayed thinking doesn't count. When Claude thinks first, the text or tool call arrives only after that thinking is done, whatever the display setting.

Changing how thinking is displayed therefore won't bring the text or tool call ahead of the thinking. The setting isn't guaranteed to be harmless either: a display setting can delay the first text. If you change one, time the first text or tool call with the old and new settings side by side, on the same tasks and in the same run.